**I send `webhooks-2026-10-07` on my Claude Admin API webhook calls. Same beta header for looking up the bucket named in a storage event?**

No, the follow-up requests for customer-owned storage have their own: `anthropic-beta: efs-2026-10-01`. `webhooks-2026-10-07` is the beta header of the organization webhooks feature. The `efs` header is needed for both requests you make when responding to `external_storage.failed` or `external_storage.recovered`: getting the bucket, and listing workspaces to see which ones are affected.

The Admin API calls such a bucket External Storage. Put the event's `data.id` in the path:

```http
GET /v1/organizations/external_storage/estrg_01SDCCSbTxrXDpWc1phhtcfK
anthropic-beta: efs-2026-10-01
```

Authenticate the request with an Admin API key or an access token that has the `org:admin` scope.